**Borders and spacing in MCP Apps**

The border and spacing guidelines for MCP Apps, interactive interfaces that appear inside Claude conversations, cover shape and layout. For borders, an app uses a limited set of corner radii and border thicknesses so that it feels native to the UI around it. For spacing, it keeps generous padding and logical groupings. Information density is balanced against readability, and the layout adapts to the constraints of the viewport it is shown in.